# Troubleshooting: `helm upgrade` hangs or times out (self-hosted Claude Managed Agents)

**Applies to:** Kubernetes deployments of self-hosted Claude Managed Agents.

**Symptom:** `helm upgrade` hangs, or gives up with a timeout.

**Before retrying:** Look at the migration, the database schema change that runs before the servers start. A Helm timeout doesn't stop its Job, and a second attempt restarts any index build that hasn't finished. Read the logs, then check the Job's status. Here `$server` holds the name of the server's Deployment:

```bash
kubectl -n cma-server logs job/$server-migrate
kubectl -n cma-server get job $server-migrate
```

Read the migration log early, while Helm is still waiting, because it can vanish once the Job stops retrying. If you missed it after a failed upgrade, run `helm upgrade` again and read the log as Helm waits.

**Cause 1: the database is large.** A log that shows no problem can mean that the migration only needs more time. Wait until the Job finishes and then repeat `helm upgrade`.

**Cause 2: another transaction blocks the migration.** The log repeats one of these lines:

```text
a migration still waits for {lock}
the database ended a migration's wait for {lock}
```

Let the blocking transaction finish if you can, since ending it throws away its uncommitted work. If you have to end it, run this statement with the `pid` from the log line:

```sql
SELECT pg_terminate_backend(<pid>);
```

A log line might carry no `pid`. In that case, find the waiting migration's row in `pg_stat_activity` and get the blocker from `pg_blocking_pids(pid)` on that row. Run `helm upgrade` again after the Job either finishes or fails.